Consistent naming, for Agent Skills, means using the same pattern for the `name` values throughout a collection, as in `testing-code`, `managing-databases` and `writing-documentation`, which all use verb + -ing. The practice makes Skills easier to reference in documentation and conversations, and it helps a reader understand what a Skill does from its name. It also makes multiple Skills easier to organize and search, and it supports a professional, cohesive skill library. Inconsistent patterns within one collection should be avoided.